**Questions and answers: replacing members of a Claude Code agent team**

These answers cover agent teams in Claude Code, an experimental feature enabled with `CLAUDE_CODE_EXPERIMENTAL_AGENT_TEAMS=1`. The lead is the session that coordinates the team, and teammates are the instances that work on its tasks.

**A teammate hit an error and stopped. Do I have to replace it?**
Not necessarily. Stopping after errors is something teammates may do, and a replacement teammate that continues the work is one of two options. The other is to give the existing teammate additional instructions directly.

**How do I see what went wrong before I choose?**
The method depends on the display mode. With in-process teammates, select the teammate in the agent panel and press Enter to view its output. With split panes, switch to that teammate's pane.

**I exited Claude Code and resumed the session. Why doesn't my teammate respond?**
In-process teammates remain stopped after you exit and resume, which is a current limitation. When the lead can't reach a teammate afterward, tell the lead to spawn a new one.

**One teammate understands the project best. Can it take over as lead?**
No. The lead is fixed, meaning that the main session holds the role for its whole lifetime. Promoting a teammate to lead isn't possible, and neither is transferring leadership. You can still talk to that teammate directly without going through the lead.